**Domain lists and user location for search in Managed Agents**

A Managed Agents agent's search tool can carry a list of allowed domains, a list of blocked domains and a user location. All three are optional, so the agent object from `POST /v1/agents` (Claude API, in beta under `managed-agents-2026-04-01`) may omit them, and the location may also be null. The lists are the string arrays `allowed_domains` and `blocked_domains`; the location is `user_location`, typed `BetaManagedAgentsUserLocation`. They appear next to `enabled` and `permission_policy` in the `web_search` entry of the `agent_toolset_20260401` configs.